# Troubleshooting: a monthly recap is missing from my Claude data export

**Applies to:** the monthly recap (the usage summary on the Reflect page in Settings) in the Claude apps, on Free, Pro, Max, and Ultra plans. Team and Enterprise plans don't have the recap.

**Symptom:** You exported your Claude data, and a recap you remember reading, or some detail about it, isn't there.

**Check 1: Did you delete it?** Selecting "Delete stored reflections" on the Reflect page removes the stored recaps of the account you're using, for all periods and on all your devices, and it can't be undone. Deleted recaps are not exported.

**Check 2: Did you delete something the recap was built from?** If a chat, session, or task that the recap used has been deleted, the app hides that recap, and the export leaves it out as well.

**Check 3: Is there a newer recap for the same months?** A new recap can replace the one covering the same months. The app hides the replaced version, so don't expect to find that older version in the export.

**Check 4: Are you looking for the conversations behind the recap?** The export holds the saved recap, but not the list of chats that the recap used. The missing list is expected behavior and not a sign of a faulty export.

**The opposite symptom:** You deleted a chat, session, or task, yet a recap that drew on it shows up in the export. This can happen, because in some cases such a recap stays stored for longer. It may appear in exports until it is removed.